In a game-localization tool, every credential goes into one config slot named "Claude token". When a studio finishes linking its Claude organization, the new token overwrites the old one, and the developer assumes that the two are interchangeable.

They are different credentials. The `access_token` returned by the code exchange in Linked billing on Claude Platform (beta) is the customer's own token. It is separate from the token of the operator service account, the identity that the back end uses to send requests on customers' behalf. The customer's token can bill only that one customer, and it works for up to 1 hour.

The tool should store each studio's `access_token` as a secret, apart from the service account's token. To get new access tokens after the hour, the app needs a `refresh_token`, which the exchange returns only if the app asked for `offline_access`.